# Turn by turn: switching thinking off late in a Claude Opus 5 conversation

This walkthrough follows one Messages API conversation in which Claude Opus 5 helps to reconcile invoices. It shows when `thinking.type`, the field that turns thinking off, may change and what the change costs.

**Before turn 1.** The developer picks an effort level of `high` or lower. Claude Opus 5 accepts `disabled` only in that range, and models with this limit can't change effort partway through a conversation. "Thinking types by model", in Thinking configuration, names all such models.

**Turns 1 to 3.** Thinking is on. The messages are cached, and thinking blocks from these turns are kept in the history.

**Turn 4, in progress.** Claude Opus 5 is in a tool loop: it calls a ledger tool, receives the result and calls it again. The remaining work looks routine, but the setting stays as it is, because `thinking.type` changes between turns and never during a tool loop.

**Turn 5.** The loop has ended, so the next request may carry the new Python SDK argument:

```python
thinking={"type": "disabled"}
```

Two costs follow. The cached messages miss because the value changed, and the blocks kept from turns 1 to 4 continue to be billed as input.

**Turn 6 and later.** Responses hold only text and tool calls. The developer watches for two faults that thinking off can cause in Claude Opus 5: a needed ledger call that gets skipped, and a call that appears as plain text without being made.